**The Claude Tag API came out October 23, 2026, so I guessed the beta header ends in `2026-10-23`. And where do I get a key for it?**

The date in the header differs from the launch date. The beta header for the Claude Tag API, which manages Claude Tag settings in Slack, is:

```
experimental-claude-tag-2026-10-21
```

For authentication you need an Admin API key with the `read:claude_tag` or `write:claude_tag` scope. Your organization's primary owner creates that key in claude.ai, so ask that person if the role isn't yours.

The beta that opened on October 23, 2026 was for Claude Enterprise organizations only. Claude Platform (Claude Console) organizations couldn't use its `/v1/organizations/claude_tag/` endpoints.